**Two checks before deploying Anthropic's legal managed agents**

Before deployment, a team should have its legal team confirm the header that will sit atop agent output. Where the agents would process material that should not be retained, both Anthropic's data retention settings and the team's own storage retention need review before anything is switched on. The anthropics/claude-for-legal cookbooks say their agents' output is attorney work product in a normal deployment. Text appended to the system prompt in every manifest, the headless append, instructs the agent to prepend text from the user's plugin configuration: the work-product header.